Diego's AI dashboard shows a shared planning document served by another team's server. To catch edits, his code refetches the document every few seconds, and most of those fetches find nothing new.

Model Context Protocol (MCP) version `2026-07-28` lets the server tell him instead. To receive resource update notifications, the client must open a `subscriptions/listen` stream with the URIs of the resources it wants to follow. The request names subscriptions such as `toolsListChanged` and `resourceSubscriptions`. The server first sends `notifications/subscriptions/acknowledged`. After that it streams `notifications/*` messages, which are tagged with `subscriptionId`. Diego replaces his timer with a `subscriptions/listen` request that includes the planning document's URI, then refreshes the dashboard when an update notification arrives. Without that open stream, his client does not receive resource update notifications.